**Paste-ready text in place of a Teams, mail or Slack send**

A user who asks for the morning production report to be shared gets the complete report plus text to paste, together with a plain statement that it will not be posted. An available send tool stays unused. Deferred offers are excluded too, such as "confirm the channel and I will post this." The rule holds for a Teams channel, mail and Slack, and it is an instruction to Claude in the approval gates of `daily-production-report`, a skill of the Claude for Manufacturing plugin.